A consultant is preparing slides on how companies in regulated fields choose the AI they build on. She needs an example in which the company stated its reasons.

Parcha, which provides AI customer due diligence to banks and fintechs, is such a case. Anthropic's customer case study reports that Parcha selected the Claude Agent SDK, an agentic framework, after two years of building with Claude models. The choice rested on proven results and deep familiarity with its capabilities.

The case study also gives the team's reasons for choosing Claude itself: extended reasoning capabilities and reliability. It calls these critical factors for compliance applications, because errors there have regulatory consequences. On her slide, the consultant lists the two years of prior experience as the basis for adopting the Agent SDK, and she attributes the two qualities to the Parcha team's own judgment.